A new hire on a renewable developer's planning team has just connected Claude to Rystad Energy's research and is unsure what to type first.

The Claude marketplace listing for Ask Analytics, the connector to Rystad Energy's analytics library, offers three typical questions he can model his own on:

- "What has Rystad published on floating offshore wind costs this year?"
- "Summarize Rystad's view on Brent price drivers for 2027 with sources"
- "Which recent reports cover LNG supply in Asia?"

All three are plain-language requests. The first asks for publications on a topic within a period, the second for a sourced summary, and the third for recent reports on a regional subject. Claude answers such questions by finding the most relevant Rystad documents, with dates and references.